**Getting the finished document out of an agent's session**

Olek, a product marketer who writes some Python, told an agent to save a competitor summary as `brief.md`. The run ended, and he wants the text for his slides. He is considering asking the agent to paste it all into chat.

In Claude Managed Agents (beta header `managed-agents-2026-04-01`), the text is already in the session's event log. Each tool call appears as an `agent.tool_use` event, and a call named `write` carries `file_path` and `content` in its `input`. Match on the file name with the Python SDK:

```python
import anthropic

client = anthropic.Anthropic()
BETAS = ["managed-agents-2026-04-01"]

brief = ""
for ev in client.beta.sessions.events.list(session.id, limit=1000, betas=BETAS):
    if (
        ev.type == "agent.tool_use"
        and ev.name == "write"
        and ev.input.get("file_path", "").endswith("brief.md")
    ):
        brief = ev.input["content"]
print(brief)
```

The loop has no `break` on purpose. The agent may have written the file more than once, so each match overwrites `brief` and the last write is kept.